**Q: I'm new to Anthropic's litigation-legal plugin. If I log that the court issued an order, I understand it may ask where the file is, but I don't have to supply one. Is that correct?**

Correct. The `/matter-update` skill, which appends dated events to a matter's history, includes a step called the seed doc prompt, and that step is optional. When an update references a document, such as an order, a filing or correspondence, the skill tells Claude to ask whether there is a path to link, and to do so without being pushy. A path that you provide goes into the history entry on this line of the template:

```markdown
**Related doc:** [path, if provided]
```